A team that wants to use Claude on Google Cloud while keeping the same data retention policy as the first-party Claude API needs the offering where Anthropic, rather than the cloud provider, is the data processor. That offering is Claude Models on Google Cloud (Anthropic managed). Its retention rules are identical to those of the Claude API, which is not something to assume for the Google managed variant.